So that responders to a live outage find a briefing instead of a blank Slack channel, Claude can begin investigating before anybody asks, provided the channel was plainly opened for that outage. The briefing says what broke and why, and proposes a fix that a person still has to confirm. In any new incident channel, Claude first loads the shared oncall memory, selects the right team's section and posts one short message. This is the `incident-init` skill in Anthropic's claude-tag-oncall plugin.